# Reference: environment variables affected by Claude Code 2.1.196 and 2.1.199

These entries describe environment variables whose effects changed in two Claude Code releases.

### `CLAUDE_ENABLE_STREAM_WATCHDOG`
Controls the streaming idle watchdog, a check that aborts and retries a response stream after 5 minutes with no events. Version 2.1.196 (June 29, 2026) switched the watchdog on by default for every provider. The value `0` disables it:

```bash
CLAUDE_ENABLE_STREAM_WATCHDOG=0 claude
```

### `CLAUDE_CODE_RETRY_WATCHDOG`
Version 2.1.199 (July 2, 2026) gave this variable two effects. It raised the default number of retries for non-capacity transient errors to 300, and it removed the ceiling on `CLAUDE_CODE_MAX_RETRIES`.

### `CLAUDE_CODE_MAX_RETRIES`
This variable was capped at 15. As of 2.1.199, the cap was lifted by `CLAUDE_CODE_RETRY_WATCHDOG`.

### `ANTHROPIC_BASE_URL`
Pointing this variable at a host that is not Anthropic's gained a side effect in 2.1.196: Remote Control was disabled.

### `CLAUDE_CODE_USE_BEDROCK`, `CLAUDE_CODE_USE_VERTEX`, `CLAUDE_CODE_USE_FOUNDRY`
Remote Control was already disabled under each of these three variables. The 2.1.196 rule for `ANTHROPIC_BASE_URL` was introduced to match them.

### Quick lookup

| Goal or symptom | Variable to check |
|---|---|
| Stop aborts of streams that are idle for 5 minutes | `CLAUDE_ENABLE_STREAM_WATCHDOG` |
| Allow more than 15 retries | `CLAUDE_CODE_RETRY_WATCHDOG` |
| Remote Control is disabled | `ANTHROPIC_BASE_URL` or a `CLAUDE_CODE_USE_` provider variable above |